# Getting your Claude Desktop configuration out through the Admin API

The settings that you edit in the Enterprise Admin Console for a Claude Desktop deployment also exist as a single JSON document that the Admin API serves. Once you have a copy on disk, you can commit it to version control and let a pipeline apply it. These steps take you from no key to a saved file.

**Create the key.** The Primary Owner does this part.

1. Sign in at claude.ai and switch to the organization of your Claude Desktop deployment.
2. Open **Organization settings > API** and click **Create key**.
3. Give the key a name and choose its scopes: `read:desktop_config` for reading the configuration, `write:desktop_config` for replacing it. When neither scope is offered, confirm that you switched to the correct organization.
4. Copy the key before you leave, since it is never shown again.

**Download the document.** Put the key in the `ANTHROPIC_ADMIN_KEY` environment variable and run this in your terminal:

```bash
curl -sS --fail-with-body https://api.anthropic.com/v1/organizations/desktop_config \
  -H "x-api-key: $ANTHROPIC_ADMIN_KEY" \
  -H "anthropic-version: 2023-06-01" \
  -o desktop-config.json.tmp \
  && mv desktop-config.json.tmp desktop-config.json
```

The response goes to a temporary file and is renamed only when the request succeeds. A failed request therefore leaves your earlier `desktop-config.json` intact, and the error text waits in `desktop-config.json.tmp`.

**Check your curl version.** The `--fail-with-body` flag requires curl 7.76 or later. An older curl can use `--fail` in its place, at the cost of losing the error message.